A task that starts on a Windows device but whose shell commands fail can point to a virtual machine that failed to start. Example causes include a blocking security policy and virtualization switched off in the firmware. On such devices, Claude Desktop on third-party (3P) learns of the problem only from that failed start. The pattern of tasks starting and Claude's shell commands failing holds for every Claude Desktop version.